**The `SendFeedback` tool in Claude Code**

`SendFeedback` is a tool added in Claude Code 2.1.247. When something goes wrong in a session, it lets Claude draft a feedback report. The draft is for the user to review and send, which is done from the `/feedback` command. Users who do not want these drafts can turn the feature off with the `feedbackDrafts` setting.